**Two token numbers with different scopes**

During code review of a grant-writing agent, a teammate objects that the whole-job figure is 200,000 tokens while each request may generate only 16,000. Surely, she says, the larger number must be lowered to fit.

It can stay. On the Claude Messages API, `max_tokens` is a hard cap on the tokens generated in one request. `task_budget`, a beta setting in `output_config` that needs the `task-budgets-2026-03-13` header, is an advisory cap on the full agentic loop, which may span many requests. Since they cover different scopes, the two are independent and neither has to be at or below the other.

With Claude Opus 5.6, `max_tokens` of 16000 alongside a budget `total` of 200000 is a valid pairing. So is the reverse ordering, such as `max_tokens` of 128000 with a `total` of 64000.